A client service associate wants to paste two paragraphs from a household's portfolio review into an email to the client. She also cannot tell whether more documents were supposed to come with the review.

The footer of the drift-analysis template, from the portfolio-rebalance-review skill in Anthropic's Claude for Financial Advisors plugin, addresses both points. It closes with: "Run client-facing excerpts through /compliance before sharing. For internal use." Her two paragraphs should therefore go through `/compliance` before the email is sent.

The footer opens with one of two statements about scope. On an analysis-only run it reads "Analysis only, per advisor request — model mapping, the draft rebalance plan and the rationale memo were not run this pass." Otherwise it reads "The model mapping and the rationale memo follow." That sentence tells her whether to expect further material.